**Predicting whether a bare request will reason**

A Claude API request that carries only a model, a token limit and messages may or may not involve extended thinking. Sent to Opus 4.7 or Opus 4.8, such a request ran with no thinking at all. Claude Haiku 5.5 and Claude Opus 5 apply adaptive thinking to it, because that mode is their default. Claude Opus 5.5, Claude Sonnet 5.6 and Claude Opus 5.6 think on every request, this one included. The setting that all of these requests leave unspecified is the `thinking` parameter.